**Which side of the chat does the reply belong on?**

Luca is writing the chat window for a small bookshop's website. Customer messages go on the right and replies go on the left. He wrote a branch that inspects every API reply to decide who is speaking, with a fallback for unexpected speakers.

With the Claude Messages API (POST `/v1/messages`), that branch is unnecessary. The Message returned has a `role` field, the conversational role of the generated message, and it is always `"assistant"`.

```json
{"role": "assistant"}
```

Luca can render every returned Message on the left. The distinction between roles matters on the input side: the `messages` parameter holds the prior `user` and `assistant` turns, each an object with a `role` and `content`. For a multi-turn chat, he records the reply as an `assistant` turn and follows it with the customer's next `user` message.